Older conversations that saw fresh activity yesterday are what a repeat pass over Claude Enterprise local sessions (those on users' machines) needs to pick up, and a filter on first activity cannot select by that. The Compliance API list endpoint, `GET /v1/compliance/apps/sessions/local`, can instead match sessions whose most recent inference call to the Claude API falls at or after a chosen time. Adding this condition alongside `created_at` bounds alters neither the sort order nor the paging. The filter is `updated_at.gte`.